Fresh repository clones and nothing else in `/workspace`: an agent that finds this on returning to an older session has lost its earlier files. In self-hosted Claude Managed Agents on Docker Compose, attached Git repositories are cloned again, while every other file is gone. That is the result of a session continuing after its volume was removed, for example following 7 idle days with no tool call waiting.